# A Python preflight check for Claude API tool definitions

Most optional properties on Claude API tool definitions combine freely, but some pairings and some tool types have limits that an application can test before sending a request. This Python function inspects one entry of the `tools` array.

```python
CODE_CALLERS = {"code_execution_20260120", "code_execution_20260521"}
NOT_ON_WAIT = {"strict", "defer_loading", "allowed_callers",
               "input_examples", "eager_input_streaming"}

def problems(tool, user_defined):
    found = []
    if tool.get("defer_loading") is True and "cache_control" in tool:
        found.append("defer_loading: true with cache_control")
    if (user_defined and tool.get("strict") is True
            and CODE_CALLERS & set(tool.get("allowed_callers", []))):
        found.append("strict: true with a code execution caller")
    if tool.get("type") == "wait_20261101":
        found += sorted(NOT_ON_WAIT & tool.keys())
    if tool.get("type") == "mcp_toolset":
        found += sorted({"strict", "allowed_callers"} & tool.keys())
    return found
```

The first test covers two properties that exclude each other. `cache_control` places a prompt-cache breakpoint at a definition and is open to every tool type. `defer_loading: true` withholds a definition from the initial system prompt until tool search returns a `tool_reference` for it. A single tool can't have both.

The second test concerns programmatic tool calling. Naming `"code_execution_20260120"` in `allowed_callers`, alone or beside `"direct"`, lets code in that sandbox version or a later one call the tool. A user-defined tool forfeits this option when it sets `strict: true`.

The third test guards the wait tool, which takes only `cache_control` from the six properties. Any of the other five earns a 400 error.

The last test handles the MCP connector, which requires a beta header. Its `mcp_toolset` entry has no `strict` or `allowed_callers` support, accepts `cache_control`, and handles `defer_loading` through the MCP toolset configuration.

The function is partial: it leaves out the computer use and browser use toolsets, which have rules of their own.